`state`, on an item of the Anthropic Terraform provider's `anthropic_telemetry_destinations` data source, says whether a telemetry destination receives deliveries. Terraform does not change `state`. After the API disables a destination, it can be enabled again through the Console or the API. Replacing it also gives an enabled destination:

```
terraform apply -replace
```

That command deletes the old destination first, however, so export stops if the API refuses the new one.